Two developers at a language-tutoring company disagree about what to hand the AI model that helps them write their Claude API integration. One has been copying in pages meant for human learners. The other asks whether anything was prepared with a model as the reader.

Alongside its learning resources, such as Courses and the Claude Cookbook, the Claude Platform documentation offers two resources optimized for AI ingestion, meaning they are designed to be taken in by a model. The API primer for Claude ingestion, at https://platform.claude.com/docs/en/claude_api_primer, is a concise API guide meant for Claude. The llms.txt file, at https://platform.claude.com/llms.txt, is a documentation index optimized for large language models (LLMs).

They divide the work by purpose. When Claude needs a compact guide to the API, they supply the primer. When the model needs an index of the documentation, they supply llms.txt.